Events whose names match the pattern `workflow_run.*` are how Claude Managed Agents reports on dynamic workflow runs. A workflow run is the background process in which an agent runs many agents in phases. Runs become possible once the agent carries this configuration:

```
multiagent: {type: "multiagent_20261001", workflows: {type: "enabled"}}
```

The asterisk in the pattern is a wildcard, so the events share `workflow_run.` as the start of their names.